**A script that sometimes misses the answer**

A release-notes script calls Claude from the shell and takes the first item of the response's `content` array as the reply. It doesn't always get the text it expects.

A response from `ant messages create` in Anthropic's `ant` CLI contains a list of content blocks, and the first one can be a thinking block. Position is therefore the wrong way to find the reply. The `--transform` flag takes a GJSON path that extracts fields from the response, and the path can select a block by its type:

```sh
ant messages create --model claude-opus-5-6 --max-tokens 1024 \
  --message '{role: user, content: [{type: text, text: "Draft a release note for the new search bar."}]}' \
  --transform 'content.#(type=="text").text' -r
```

The path `content.#(type=="text").text` picks the block whose type is `text` and returns its text. The `-r` flag, short for `--raw-output`, prints the string unquoted.